**Setting or prompt: which one controls Claude Opus 5's wordiness?**

*Reviewing a pull request where a colleague lowers effort on Claude Opus 5 "to make answers shorter." Approve or push back?*

Push back. On Claude Opus 5, the default responses shown to users can be lengthy, and turning the effort setting down doesn't reliably trim them. The change might look like it works on a few test questions, but you can't count on it.

Ask your colleague to handle length in the prompt by stating plainly that answers should be concise, for example:

```text
Keep your answers concise. Give the direct answer first and leave out background the user didn't ask for.
```

The Claude Opus 5 prompting guide also offers a sample instruction under "Response length and verbosity."